**We label our claude.ai Projects with a cost code. My usage query already uses five dimensions, so am I out of room to split by that tag?**

There's still room. On the Claude API's beta `GET /v1/organizations/analytics/usage` endpoint, tags in `group_by[]` have their own allowance of up to 5 and don't count toward the 5 dimensions. Write a claude.ai Project tag as `tags.claude_project[<key>]`:

```
group_by[]=tags.claude_project[cost_code]
```

A second kind, `tags.claude_apps[<key>]`, works the same way. The two kinds share the limit of 5, so three of one and two of the other fills it. With `time_bucket_width` set to "1h" or "1m", only 1 tag is allowed.

Tag grouping can shorten the allowed date range and can't be combined with RBAC group grouping or filtering. It returns a 400 for a parent organization's API key or where the organization can't use these tags.